A Brooklyn butcher shop and a rebuilder of automotive power modules appear as the featured small businesses across one Claude Academy course. They are Prospect Butcher Company and MAKS TIPM Rebuilders, and they joined Anthropic and PayPal as partners in creating it. Anthropic holds the 2026 copyright, and the license is CC BY-NC-SA 4.0. The course in question is "AI Fluency for small businesses."